`morning-note` is a slash command in the equity-research vertical plugin of Anthropic's GitHub repository anthropics/financial-services. Vertical plugins in that repository bundle skills, slash commands and data connectors by financial-services vertical. The command is defined in the file `plugins/vertical-plugins/equity-research/commands/morning-note.md`, whose frontmatter reads:

```
---
description: Draft a morning meeting note
argument-hint: ""
---
```

Its description is "Draft a morning meeting note", and its argument hint is an empty string.